`ANTHROPIC_BASE_URL` overrides the default API endpoint for a self-hosted worker in Claude Managed Agents (beta). It is optional, and you set it on the worker host. `ANTHROPIC_WEBHOOK_SIGNING_KEY` has a different job and a different location: it verifies incoming webhook payloads, and you set it on a webhook handler host.

```bash
# Worker host (optional)
export ANTHROPIC_BASE_URL="<API endpoint>"

# Webhook handler host
export ANTHROPIC_WEBHOOK_SIGNING_KEY="<signing key>"
```